**Cache cost of image removal in Claude Code**

Image removal, which Claude Code performs when a request would pass its image and PDF count or size limit, invalidates part of the prompt cache. The cache matches the start of each request exactly, and dropping older images alters the messages that held them. The next request therefore reprocesses the conversation from the earliest altered message onward. Claude Code removes images a batch at a time, so the cost is one slower turn per batch, not one per new screenshot.